**Does removing the add-in erase conversations?**

Conversations and uploaded skills survive an uninstall followed by a reinstall of the same add-in on the same device. Removing an Office add-in resembles deleting a bookmark, which leaves the site's cookies untouched. The store belongs to the web address, not to the install entry, and for that reason a reinstall of Claude for M365 leaves the data intact.